**My understanding is that every request in Grok Build goes to one fixed model. Have I got that right?**

No. According to its Claude Marketplace listing, Grok Build, an AI coding platform, routes each request to the best model for the task at hand. The choice is therefore made request by request, and different tasks can end up with different models. The listing names two factors that the routing balances: intelligence and cost. It presents this feature under the heading "The right tool for the job". That the chosen model is the best one for a given task is the listing's claim about Grok Build's routing.